**Q: A Claude Code session we wanted to go back to has vanished. Is there any record of it being deleted?**

Check the Compliance API activity feed for `ccr_session_deleted`, the activity that records the deletion of a Claude Code session. Its `session_id` field, a string such as "cse_01HX...", identifies the session that was deleted, so you can match it against the ID of the one you're missing. The event also has an `actor` field and an optional `created_at`.

```
GET /v1/compliance/activities?activity_types[]=ccr_session_deleted
```

This endpoint returns a paginated list, and a short page doesn't signal the end. Continue requesting pages until `has_more` comes back `false` before you conclude that no matching deletion is listed.